Hiroshi, a contractor configuring a bank's call center, wants a script that creates, edits and inventories the named values the center stores, along with the groups that hold them. How many permissions does that take?

These are Zoom Contact Center variables and variable groups. `granular-scopes.md`, in the Zoom plugin for Claude from Anthropic's knowledge-work-plugins repository, lists parallel OAuth scopes (permission strings) for the two:

| Action | Variable | Variable group |
|---|---|---|
| Create | `contact_center:write:variable:admin` | `contact_center:write:variable_group:admin` |
| Get | `contact_center:read:variable:admin` | `contact_center:read:variable_group:admin` |
| Update | `contact_center:update:variable:admin` | `contact_center:update:variable_group:admin` |
| Delete | `contact_center:delete:variable:admin` | `contact_center:delete:variable_group:admin` |
| List | `contact_center:read:list_variables:admin` | `contact_center:read:list_variable_groups:admin` |

Listing has its own scopes, separate from getting a single item. Hiroshi's script creates, updates and lists both kinds, which takes six scopes. Adding get and delete for both brings the total to ten.